**Code review: a per-turn model router in a Claude chat service**

*Change under review.* The pull request adds a router to a multi-turn assistant built on the Claude API. For each user turn it picks a smaller Claude model if the message looks routine and a larger one if it looks hard. The stated goal is lower latency.

*Comment 1, blocking: switching models mid-conversation.* Each switch starts the prompt cache over, so the conversation's cached prefix stops helping, and uncached input tokens add to time to first token. For many pairs of models, a switch also drops the thinking that the earlier model produced. Please pick the model once per conversation. It is fine for different kinds of traffic, such as quick lookups and long research sessions, to run on different models, as long as each conversation stays on one.

*Comment 2: use effort for the per-turn variation.* Effort sets how many tokens the model spends, and it is the setting to change inside a conversation. The per-message form of effort varies it between user turns and keeps the cached prefix. That fits this mix of routine and hard turns: raise effort on the hard ones only, and the cache survives. Confirm when a per-message change takes effect, and what restrictions apply, before merging.

*Comment 3: the difficulty check still matters.* Some component must still label a turn as hard. Where the application already knows the task type, use that. The classifier in this change can do the job otherwise, but its own wait and its wrong labels belong in the latency and quality results, so include it in the eval run.